A cache read in Claude prompt caching is billed as a share of the model's base input price, and that share varies by model:

| Share of base input price | Claude models |
| :---- | :---- |
| 2.5% | Fable 5.2, Mythos 5.2, Fable 5.1, Mythos 5.1 |
| 5% | Opus 5.6, Opus 5.5, Sonnet 5.6, Sonnet 5.5 |
| 10% | Most models, including Opus 4.5 |

On Claude Opus 4.5, 10% of the $5 input price works out to $0.50 per million tokens.